`expiresInSeconds` is a parameter of `$client->files->upload()` in the Anthropic PHP SDK that sets when a Claude Files API file expires. Its value is a whole number of seconds counted from the upload. The lowest allowed value is 3,600 (1 hour) and the highest is 7,776,000 (90 days). The call needs SDK 0.43.0 or later and no beta header.

```php
use Anthropic\Core\FileParam;

$temporary = $client->files->upload(
    file: FileParam::fromString($content, 'report.txt', contentType: 'text/plain'),
    expiresInSeconds: 86400,
);
```